`google-sheets-array-formulas` belongs to the Google Sheets Skills - Automations.app plugin, which Automations.app offers in the Claude marketplace. The skill deals with spilling formulas in Google Sheets, covering both their design and their troubleshooting. Its description names the approaches it uses for this work: ARRAYFORMULA, FILTER, MAP, or simple scalar formulas.